The runbook for an esports tournament platform schedules a maintenance outage whenever its in-house signing authority is replaced. With matches running in every time zone, the on-call engineer wants to swap the authority behind the MCP server connection without that outage.

MCP tunnels on Claude Platform (research preview) allow it: a tunnel can hold up to two active CA certificates at a time, which permits zero-downtime rotation. She uploads the new CA while the old one is still active:

```http
POST /v1/tunnels/{tunnel_id}/certificates
Authorization: Bearer <token>
anthropic-version: 2026-10-21
anthropic-beta: mcp-tunnels-2026-06-22
```

The upload must be a single PEM-encoded certificate of up to 8 kB, so a bundle holding old and new together doesn't qualify. The token comes from Workload Identity Federation with the `workspace:manage_tunnels` scope. The proxy's new server certificate must be signed directly by a registered CA.